A staff trainer at a health plan has to show reviewers a full case from start to finish on Thursday, and she has no example request prepared.

The Prior Authorization Review Skill in Anthropic's Claude for Healthcare plugin includes sample case files for demonstration, stored in `assets/sample/`. When those files are used, the skill operates in demo mode and walks through the complete workflow with a pre-configured lung biopsy case. Demo mode skips one lookup: the NPI (National Provider Identifier) MCP call that normally validates provider credentials, and it skips that for the sample provider only. All other MCP (Model Context Protocol) calls, namely ICD-10 and CMS Coverage, execute normally. The trainer's audience will therefore see the diagnosis code validation and coverage policy search run as usual.